An ERROR line from the `answers` command of the `/math-proof:siege` bookkeeping script replaces the usual report of which worker answers are finished. The skill, part of the math-proof plugin for Claude Code, says it is safe in that case to correct the command and run it again. The expected order is the run directory first, then query stems such as `round2_q1`:

```
SCRIPT answers DIR {Q1} {Q2} …
```

Here `SCRIPT` denotes the script and `DIR` the run directory.